Priority Tier capacity on the Claude API is not one pooled token figure. A commitment states two amounts, each measured per minute: a number of input tokens per minute and a separate number of output tokens per minute. Priority Tier is the service tier whose requests the API prioritizes over all others. Service tiers are legacy, and these commitments are no longer available for purchase, so the two amounts describe contracts that organizations already hold and can use through the contract end date.